Some workloads on Claude Platform depend on intelligence more than on low cost. Examples include scientific or mathematical applications, complex reasoning, tasks that call for nuanced understanding, advanced coding, agents that work with high autonomy, and any application in which accuracy matters more than price. These suit the capability-first approach, in which the first implementation uses Claude Opus 5.6 and efficiency tuning follows.